**Q: New to MCP tunnels in Claude Enterprise. I added my server to the proxy config in our Docker Compose setup. Am I done?**

Not yet, because each route (a name mapped to an internal server) is listed twice. The proxy config, `config/mcp-proxy.yaml`, holds the name and URL under `routes`:

```yaml
routes:
  docs: http://docs-mcp.example.corp:8080
```

The tunnel client config, `config/tunnel-client.yaml`, holds only the name under `servers`:

```yaml
servers:
  - name: docs
```

Repeat both entries for every server that you route to. If this deployment is another install of a tunnel that already exists, don't choose a new set: use the same routes as the existing install.